Arjun has inherited a log full of bare identifiers from a former teammate's export of cloud-run Claude sessions, and the column headers are gone. He needs to work out which value is which.

The export came from the Compliance API's List remote sessions endpoint (`GET /v1/compliance/apps/sessions/remote`), for Cowork sessions in Anthropic-managed cloud environments. Its example 200 response, shortened here, shows type prefixes:

```json
{
  "data": [
    {
      "id": "cse_01A0000000000000000000000",
      "organization_uuid": "00000000-0000-0000-0000-000000000000",
      "user": { "id": "user_01A0000000000000000000000" },
      "claude_project_id": "claude_proj_01Nm7PqRsTuVwXyZaBcDeFgH",
      "scheduled_task_id": "trig_01A0000000000000000000000"
    }
  ],
  "next_page": "page_AAE..."
}
```

In that example, `cse_` marks the session `id`, `user_` marks `user.id`, `claude_proj_` marks `claude_project_id`, `trig_` marks `scheduled_task_id` and `page_` marks `next_page`. The `organization_uuid` is a plain UUID with no prefix. Arjun can use these to relabel his columns, but his code should not parse `next_page`, an opaque pagination token whose format may change without notice.